# Interview practice: "Your agent must raise effort and gain a tool partway through. When?"

**Setting given to the candidate.** A triage agent on Claude Sonnet 5 uses the Claude API's 5-minute prompt cache and compaction, which summarizes history once the prompt passes 80,000 tokens. It starts at low effort.

**A strong answer.** "Both edits break the cache, so I'd make them together on the first request after the first compaction. In Anthropic's August 2026 test of this setup, cache reads were 91% of prompt tokens with that timing, the same as with no edits. Mid-session timing gave 85%."

**Follow-up: why not one request earlier, on the request that triggers compaction?** "Reads fell to 86% there. The summarization pass wrote the 81,000-token context to the cache instead of reading it."

**Follow-up: what does waiting save?** "On August 24, the mid-session effort change and tool rewrote 39,000 and 60,000 cached tokens, $0.23 USD per session. The post-compaction arm cost $0.20 USD less per session, with a 95% confidence interval of $0.11 to $0.29 USD."

**Follow-up: is it cheaper than never changing anything?** "Its total was lower, but caching isn't why. Re-write costs were within $0.01 USD of the no-change arm. Early low-effort requests and second compactions in two no-change sessions explain the difference."

**Follow-up: does accuracy suffer?** "Barely any movement: 14.2 of 20 labels in each August 24 arm, and 14.7 in the August 25 triggering-request arm."

**Extra credit.** The candidate notes that on November 9, 2026, a tool added after compaction drew a 400 error on Claude Opus 5.5 and Claude Fable 5.2 with adaptive thinking and `prefix_mismatch_behavior` set to `"error"`.